A sales enablement lead at a software company wants her reps to stop improvising the shape of every first message, whether they write it, say it on the phone or send it through a professional network. The Common Room plugin, a partner-built plugin in Anthropic's knowledge-work-plugins GitHub repository, connects Claude to Common Room's MCP server and includes a skill called compose-outreach. That skill's outreach formats guide, the file `outreach-formats-guide.md`, sets guidelines for three channels: email, call scripts and LinkedIn messages. An email runs 3-5 sentences at most, a call script has three timed parts, and a LinkedIn message stays within 300 characters. The guide also matches tone to the context of the contact and lists habits to avoid on all three channels.